**Computer use choices for Claude Haiku 5.5 on Amazon Bedrock**

*We deploy through Bedrock. Which tool and header pairs are valid? Our Claude Haiku 4.5 agent has `computer_20250124`.*

On Amazon Bedrock you have two options with Claude Haiku 5.5. One is the `computer_toolset_20260801` toolset, declared as `{"type": "computer_toolset_20260801"}` in `tools`. The other is the `computer_20251124` tool, sent with the `computer-use-2025-11-24` beta header, which Claude Haiku 5.5 accepts on Amazon Bedrock in addition to the toolset.

Your current tool isn't among them. A request to Claude Haiku 5.5 that declares `computer_20250124` returns a 400 error. The names look alike, so compare the dates carefully: `computer_20251124` goes with `computer-use-2025-11-24`, while `computer-use-2025-01-24` is the header for the older Claude Haiku 4.5 tool.